**MCP tools change logged with both values null. Bug?**

Compliance API, `claude_user_settings_updated`, an `mcp_tools_enabled` update. `organization_id` on the activity is null too.

That is expected behavior. An `mcp_tools_enabled` update records a change to the user's MCP tools setting, and its `previous_value` and `current_value` are optional maps of booleans, or null. Whenever the activity's `organization_id` is null, both values are always null. The feed from `GET /v1/compliance/activities` tells you that the change happened but doesn't return what it was.

```json
{"type": "mcp_tools_enabled", "previous_value": null, "current_value": null}
```

Values can appear only on activities where `organization_id` is set, and even there they may be partial, null or absent.